**The three data families in Anthropic's Financial Analysis Solution**

Anthropic's Financial Analysis Solution (FAS) is a foundation that financial institutions can use to build AI agents for financial services. Anthropic's financial services guide to building autonomous AI agents says FAS speeds agent development through pre-built integrations with over 10 financial data providers, and it groups them into three families according to the kind of data they supply.

The first family is market intelligence. FAS connects directly to FactSet, S&P Capital IQ and other data sets, and through these connections an agent can reach real-time market data, corporate fundamentals and historical analytics. No custom API development is needed for this access.

The second family is deal and company data. Here the named providers are Daloopa, Morningstar and PitchBook. With these integrations an agent can automatically pull deal comparables, financial metrics and industry benchmarks, and the intended setting is due diligence workflows.

The third family is enterprise analytics, and it covers proprietary material. FAS has native connections to Databricks, Snowflake and Box, through which agents can access proprietary data lakes, financial models and internal research.

Each family answers a different question for an agent. Market intelligence tells it what is happening in markets now and what happened historically. Deal and company data tells it how comparable transactions and companies look. Enterprise analytics gives it the models and research held in proprietary stores.